# Questions about rejected requests under SEP-2243's MCP headers

These answers describe SEP-2243, a Final Model Context Protocol (MCP) proposal created 2026-02-04 for the Streamable HTTP transport. It is a record of the accepted design; the current MCP specification is the authority for present requirements.

**My valid JSON-RPC body was refused after I moved to the new protocol version. Why?**
Check for the standard headers. On the MCP version that introduces them, existing clients and SDKs have to send `Mcp-Method` with all requests and notifications, plus `Mcp-Name` for `tools/call`, `resources/read` and `prompts/get`. A server implementing that version MUST reject a request that omits a required one. The SEP's conformance cases specify status 400 with error code `-32001`.

**How much work is the fix?**
It is one or two additional headers per message. Clients already set headers like `Mcp-Protocol-Version`.

**Can an older client avoid the headers?**
That depends on the server. When an older protocol version is negotiated, a server MAY accept requests without them, but this is permission rather than a requirement.

**The headers are present and the request is still refused. What else?**
Compare them with the body. This pair disagrees:

```
Mcp-Name: foo
"params": {"name": "bar"}
```

Servers MUST validate that header values equal the corresponding body values.

**Why is the match so strict?**
It blocks header spoofing, where mismatched headers manipulate routing while a different operation executes. Without the check, a malicious client could claim another tenant identifier to bypass rate limits, disguise the operation to evade security policies, or send work intended for a high-security region through a less-secured one.